**Q: I heard Claude artifacts can run as their own apps on my computer now. When did that happen, and does it work on Windows or just Mac?**

It works on both. Anthropic's Claude changelog entry dated November 24, 2026, announced that installing a Claude artifact as a desktop app was rolling out in beta, on Mac and on Windows. The feature lives in Claude Desktop. An artifact installed this way gets its own icon and opens in its own window; the announcement's example showed a Team planner artifact running in a separate app window. The changelog labeled the feature as a beta and described it as rolling out on that date.